Diego joined a logistics company last week and cannot yet name the tables that hold shipment data. His team has linked its data warehouse to Claude through an MCP server, the connection that lets Claude explore schemas and query the warehouse directly. With that connection in place, the `/write-query` skill in Anthropic's Data Analyst plugin tells Claude to discover the schema in four moves. It searches for relevant tables based on the user's description. It inspects column names, types and relationships. It checks for partitioning or clustering keys that affect performance. It looks for pre-built views or materialized views that might simplify the query. This step applies only when a data warehouse MCP server is connected, which is the case for Diego, so he can describe the shipments he wants in plain words.